A parks coordinator is starting a playground inventory from nothing and asks which building blocks Claude can make or change in her mapping account. The tool list of the GIS Cloud MCP server, shown in its Claude marketplace listing, answers by name. Its creation and modification tools include:

```
create_map
create_layer
create_feature
create_form
create_table
create_table_row
create_bookmark
add_table_columns
bind_form_to_layer
bulk_update_features
```

Seven of these create things: maps, layers, features, forms, tables, table rows and bookmarks. The remaining three change what exists, by adding columns to a table, binding a form to a layer, or updating features in bulk. The coordinator describes the inventory in plain language. Under GIS Cloud's propose-confirm model, as its listing states, she approves every write.